An admin launching Claude Code, Anthropic's AI coding agent, will keep hearing the same developer questions in Slack: whether it works in VS Code, where the code goes, what to try first. Short ready-made answers to these, along with prompt templates for common tasks and a links directory, are collected in the quick-reference part (Part 3) of the Claude Code communications kit. Because new Claude Code releases arrive often, details tied to a particular version need confirming at code.claude.com/docs before they are shared with staff.